Before a product launch, Devon, the lead developer of a language-tutoring app, wants to confirm from his terminal which caps apply to the production Claude workspace, instead of messaging the administrator and waiting. His team runs on Google Cloud (Anthropic managed).

List Workspace Rate Limits, an endpoint in the Claude API's beta reference, returns those values. On Google Cloud the whole curl command is:

```bash
curl https://claude.googleapis.com/v1/projects/$ANTHROPIC_GOOGLE_CLOUD_PROJECT/locations/global/claudeOrganization/invoke/v1/organizations/workspaces/$WORKSPACE_ID/rate_limits \
    -H 'anthropic-version: 2026-10-21' \
    -H "Authorization: Bearer $(gcloud auth application-default print-access-token)"
```

Devon sets two variables, `ANTHROPIC_GOOGLE_CLOUD_PROJECT` for the project and `WORKSPACE_ID` for the workspace, and `gcloud` supplies the access token from application default credentials. By default the response covers only limits with a workspace-level override, meaning a value stored on the workspace itself. To see organization-level values the workspace inherits as well, he adds the query parameter `include_inherited=true` and reads each value's `source`.